"DRI-ing Your Career" is a webinar listed on claude.com with a date of October 13, 2026, from 10:00 to 11:00 AM PT. It belongs to the "Guest Lecture: Leadership in Engineering" series. DRI stands for Directly Responsible Individual, and the session applies that role to a person's own career. The listing carries a disclaimer that the views expressed are the speakers' own, not Anthropic's.